# Spot the bug: four rejected toolset declarations

Each case comes from a Claude Messages API request that uses a client toolset, meaning `computer_toolset_20260801` or `browser_toolset_20260801`, where one entry declares a fixed set of member tools.

**Case 1**

```json
{
  "type": "browser_toolset_20260801",
  "configs": {
    "javascript_exec": { "cache_control": { "type": "ephemeral" } }
  }
}
```

A member's value may hold `enabled` and `defer_loading` and nothing else. The API also rejects a key that isn't a real member name, and a `configs` that disables every member. Drop the entry from `tools` if Claude should have none of them.

**Case 2**

```json
{ "type": "computer_toolset_20260801", "defer_loading": true }
```

The flag is in the wrong place, which produces an `invalid_request_error`. Set it member by member in `configs`, with one shared value across all enabled members, because tool search loads the toolset as one definition. Mixed values fail with the same error.

**Case 3**

```json
{ "type": "computer_toolset_20260801", "strict": true }
```

Toolset entries don't support `strict: true`. Two related features return `invalid_request_error` as well: `input_examples`, and a code execution caller in `allowed_callers`, which rules out programmatic tool calling.

**Case 4**

A request lists `browser_toolset_20260801` and a user-defined tool named `browser`. The toolset claims that name, so the custom tool must be renamed. A tool named `computer` conflicts with the computer toolset in the same way, and listing one toolset twice is also an `invalid_request_error`. One computer toolset next to one browser toolset is valid.